**`GET /v1/compliance/apps/sessions/local`**

This endpoint of Anthropic's Compliance API lists local sessions. Its scope is the set of organizations that the key may read, and the listing runs across those organizations. A local session is one that a user ran in a Claude app on their own computer while signed in with their organization account. The operation is titled "List local sessions".

```
GET /v1/compliance/apps/sessions/local
```